# Passing a short-lived token to a proxy ahead of the Claude apps gateway

Some organizations put a proxy in front of their self-hosted Claude apps gateway and make it demand a short-lived token in a header of its own. A token like that has to be renewed, so Claude Code obtains it from a script and reruns that script for a fresh value. Developer machines must have Claude Code v2.1.341 or newer for this to work. The setting that names the header-printing script is `customHeadersHelper`.